**Q: Is it true that Anthropic teams can sometimes sign off on their own project security reviews?**

Yes, under a condition. Jason Clinton, Anthropic's Deputy CISO, wrote in his July 21, 2026 article on securing the company's software development lifecycle that teams were allowed to approve their own project if Claude deemed the launch low enough risk. The assessment comes from Anthropic's automated project security review (PSR), a web application that analyzes a project's design document for potential vulnerabilities. The security team permitted self-approval only once it had gained confidence that Claude was accurate in assessing risk.